**"invalid access token" errors on the Zoom Team Chat API**

An "invalid access token" error from a Zoom Team Chat API call is almost always caused by missing scopes or the wrong app type, according to the team-chat skill in the partner-built Zoom plugin for Claude. Calls to the Team Chat API require a user token, and that token must carry the right scopes. The skill lists this among its common pitfalls.